A real-estate listings company got odd valuations from Monday's agent job. The developer never captured the plan behind it, so she intends to run the same task again and ask for the plan this time.

The rerun would give her the wrong plan. In Claude Managed Agents (beta), the plan is a dynamic workflow written by the agent, and a new run has a new workflow, so the rerun's plan is not Monday's.

She can instead return to Monday's session and, with no run open, ask that agent to print the workflow it started the run with, telling it not to start another run. This is a paid turn. If the session is archived or the agent no longer has the workflow, she works from Monday's events and threads, such as the phases in `workflow_run.created`.